Visitors to a landing page should not need to scroll before they can act, which is why the call to action belongs above the fold there. Emails and blog posts delay it: an email establishes value first and keeps the request out of its first sentence, and a blog post saves it for the end, after earning the reader's trust. These placement rules come from the content-creation skill of the marketing plugin in Anthropic's knowledge-work-plugins repository.